Unfinished JSON can sit in an early `text` block of a Claude Sonnet 5.6 response, and fields may be ordered differently from the schema. Code that reads structured outputs or strict tool use results from the Messages API should therefore parse the final `text` block and access values by key. One test comes before any of that: the stop reason. A JSON output is usable only at `end_turn`, while tool calls should be executed only at `tool_use`.